# Fact sheet: availability and observability of Claude Managed Agents

**Release status.** Claude Managed Agents is in beta on the Claude API and on Claude Platform on AWS. Its beta header is `managed-agents-2026-04-01`.

**Supported models**

| Family | Model IDs |
| --- | --- |
| Fable | `claude-fable-5-2`, `claude-fable-5-1`, `claude-fable-5` |
| Mythos | `claude-mythos-5-2`, `claude-mythos-5-1`, `claude-mythos-5`, `claude-mythos-preview` |
| Opus | `claude-opus-5-6`, `claude-opus-5-5`, `claude-opus-5`, `claude-opus-4-8`, `claude-opus-4-7`, `claude-opus-4-6`, `claude-opus-4-5-20251101` |
| Sonnet | `claude-sonnet-5-6`, `claude-sonnet-5-5`, `claude-sonnet-5`, `claude-sonnet-4-6` |
| Haiku | `claude-haiku-5-5`, `claude-haiku-4-5-20251001` |

**Data retention.** A session is a stateful resource, so its transcript stays in place until you delete it. Managed Agents is not eligible for ZDR. The single exception is self-hosted Managed Agents under Legacy ZDR.

**Observability.** Three mechanisms report on a session, and each one answers a different question:

- *What did the agent do?* The session viewer in the Claude Console shows this without any code. Only Developers and Admins can open it.
- *What did the work consume?* The session object carries a `usage` field (named `Usage` in C# and Go) with cumulative totals.
- *How does the session appear in my own monitoring?* OpenTelemetry tracing delivers the session's turns, model requests, and tool uses to your observability platform.